**Single quotes turning into double quotes: proof that the hook ran**

If Claude writes single-quoted strings into a JavaScript file and you later find double quotes there, Prettier's default settings did that, and your formatting hook works. This kind of check is needed because Claude Code displays no message in the conversation after a successful run. The hook in question is a `PostToolUse` command hook with the matcher `Edit|Write` that passes the edited file's path to `npx prettier --write --ignore-unknown`.